**Q: What failure case should I design for before shipping fast mode on the Claude API to production traffic?**

Design for 429 rate-limit errors. Fast mode, set through the `speed` field, needs two answers from the Fast Mode documentation before you write the error handling: how it is rate-limited, and whether fast and standard speed share cached prefixes. A cached prefix is the opening part of a prompt held in the prompt cache. If the two speeds don't share prefixes, a request that drops to standard speed after a 429 also starts from a cold cache, so its uncached input adds to the time to first token. In that case a fallback request loses both the faster output and the cache hit, and your plan for 429s should account for both.